# Code review: a model allowlist for Managed Agents in TypeScript

A pull request adds a check that runs before an internal tool accepts a model choice for Claude Managed Agents.

```typescript
function isSupported(model: string): boolean {
  return /^claude-(opus|sonnet)-5/.test(model);
}
```

**Comment 1: the pattern rejects supported models.** Managed Agents also supports the Fable, Mythos, and Haiku families listed below. It supports four Opus 4 IDs (`claude-opus-4-8`, `claude-opus-4-7`, `claude-opus-4-6`, `claude-opus-4-5-20251101`) and `claude-sonnet-4-6` as well, all of which this expression turns away.

**Comment 2: the pattern accepts strings that aren't supported IDs.** Any text after the `5` passes, typos included. An explicit set avoids both faults:

```typescript
const SUPPORTED = new Set([
  "claude-fable-5-2", "claude-fable-5-1", "claude-fable-5",
  "claude-mythos-5-2", "claude-mythos-5-1", "claude-mythos-5",
  "claude-mythos-preview",
  "claude-opus-5-6", "claude-opus-5-5", "claude-opus-5",
  "claude-opus-4-8", "claude-opus-4-7", "claude-opus-4-6",
  "claude-opus-4-5-20251101",
  "claude-sonnet-5-6", "claude-sonnet-5-5", "claude-sonnet-5",
  "claude-sonnet-4-6",
  "claude-haiku-5-5", "claude-haiku-4-5-20251001",
]);

function isSupported(model: string): boolean {
  return SUPPORTED.has(model);
}
```

**Comment 3: keep the date suffixes.** Two of the 20 entries carry a date, `claude-opus-4-5-20251101` and `claude-haiku-4-5-20251001`. Copy them exactly as written. One Mythos entry, `claude-mythos-preview`, has no version number, which is another case that numeric patterns miss.

**Comment 4: record the feature's status beside the list.** Managed Agents is a beta feature whose beta header is `managed-agents-2026-04-01`. Add a comment with that value so that readers know which beta the set describes. The tool's help text should also name the two supported platforms, the Claude API and Claude Platform on AWS, and mark both as beta.